The "your own CA" option for a Claude Enterprise MCP tunnel changes who creates the certificate authority (CA), but the CA key still ends up in the deployment. You create the CA and an Owner adds it in claude.ai, while the tunnel stack's setup component issues and renews the server certificate for the proxy. To have the CA key outside the deployment, move one step further and choose your own server certificate.